# Worked example: reviewing a pull request to anthropic-cli

Suppose a hypothetical pull request arrives at anthropics/anthropic-cli, the repository of the `ant` CLI for the Claude Platform. A reviewer applies the repository's REVIEW.md to five changes in it.

**A new hand-written public name spells "API" as "Api" in PascalCase.** This is Important. Initialisms take capitals, as in `APIKey` and `UserID`, except at the start of a camelCase name, and a product name that is not an initialism keeps its capitals, as `GitLab` does. The reviewer first confirms that the name does not override or implement an existing one and is not the same option on another client, because those cases are exempt.

**The code fills in a default on a request the caller built.** REVIEW.md counts this as Important, along with validating, reordering or dropping part of such a request. A client-side copy of validation the API already does would be reported too.

**A branch fails on any enum member it does not recognize.** Code that fails on an enum member, union variant or field unknown to this version is Important.

**The credential order in `getDefaultRequestOptions` is changed, and nothing else is.** The reviewer reports it, because `warnIfMultipleAuthSources` and `credWinner` in `authStatus` have to make the same change.

**A five-line comment sits on a non-public function.** A comment that runs past three lines on a symbol that is not public is Important. The length limit would not apply to a public symbol, but a comment that restates the code is reported on either kind.

All five changes go into the review as Important findings.